On January 5, 2026, an Opus model stopped being available on the Claude API and other Anthropic-operated platforms, and Anthropic recommends `claude-opus-4-8` for the work it handled. Notice of the deprecation dated from June 30, 2025. The model was Claude Opus 3, which developers can recognize in their code by the ID `claude-3-opus-20240229`.